**How to work through the `zoom-video-sdk-unity` skill**

The `zoom-video-sdk-unity` skill belongs to the partner-built Zoom plugin in the anthropics/knowledge-work-plugins repository on GitHub. Open it at `partner-built/zoom-plugin/skills/video-sdk/unity/SKILL.md` when you are building a Unity app that integrates the Zoom Video SDK wrapper APIs. The skill covers Zoom Video SDK for Unity wrapper integrations, and under the heading "Start Here" it lays out nine files in a numbered order.

1. Read `unity.md` first.
2. Move to the first concept file, `concepts/lifecycle-workflow.md`, on the lifecycle workflow.
3. Continue with the second concept file, `concepts/architecture.md`.
4. Study the session-join pattern example in `examples/session-join-pattern.md`.
5. Look through `scenarios/high-level-scenarios.md` for the high-level scenarios.
6. Turn to the reference files, beginning with the Unity reference map in `references/unity-reference-map.md`.
7. Check `references/environment-variables.md` for environment variables.
8. Read `references/versioning-and-compatibility.md` on versioning and compatibility.
9. Finish with `troubleshooting/common-issues.md`, which covers common issues.

The order runs from the opening file through concepts, an example, scenarios and references, and it places troubleshooting last.

One more file sits outside the numbered list. Under a separate "Operations" heading, the skill links to `RUNBOOK.md` and describes it as a "5-minute preflight and debugging checklist." That description gives the runbook two uses, a preflight check and a checklist for debugging, so consult it in either situation.